The self-hosted sandbox option in Claude Managed Agents (beta) has a gap around vaults: `environment_variable` credentials are not yet supported there. Those credentials normally store an opaque placeholder in the sandbox and substitute the real secret when an outbound request leaves, so the agent never sees it. The same behavior can be reproduced by running a proxy of your own that replaces placeholder values with the real secrets at egress.